**Q: I'm new to Claude's Message Batches API. What does the request body look like, and how many prompts fit in one batch?**

The body of the beta `POST /v1/messages/batches` endpoint has a `requests` array, which must hold at least 1 and at most 100,000 items. Each item is an individual request to create a Message and has two parts: `custom_id`, a string that you choose to identify the request, and `params`, an object holding the Messages API creation parameters for that request.

```json
{
  "requests": [
    {
      "custom_id": "greeting-1",
      "params": {
        "model": "<model>",
        "max_tokens": 1024,
        "messages": [{"role": "user", "content": "Hello, Claude"}]
      }
    }
  ]
}
```

Replace `<model>` with the model that should complete the prompt. An empty `requests` array falls below the minimum of one item.